# Worked example: taking Claude Code on GitLab from trial to production

A platform team wants Claude to help with failing tests and feature work in its GitLab project. It adopts Claude Code for GitLab CI/CD, noting the beta status. The integration suits pipeline work because it is built on the Claude Code CLI and Agent SDK, which allow Claude to be used programmatically in CI/CD jobs and in custom automation workflows.

**Trial.** The team adds the Claude job and the `ANTHROPIC_API_KEY` variable, then tests in both available ways. An engineer first runs the job manually from **CI/CD** → **Pipelines**. Next she triggers it from a merge request (MR), which lets Claude propose updates in a branch and open an MR if needed.

**Choosing tasks.** The team lists what it will hand over. Claude Code can fix bugs and regressions flagged by tests or comments, and it can build a feature in a branch before opening an MR. Creating and updating MRs from issue descriptions or comments is on the list too, as is answering follow-up comments with revised changes. For a slowdown in the last release, it can analyze the performance regression and propose optimizations.

**Production.** The team moves to the manual setup, which is recommended for production and fits anyone wanting more control or an enterprise provider. Provider access comes first, in one of three forms:

- Claude API: a masked CI/CD variable holding `ANTHROPIC_API_KEY`.
- Amazon Bedrock: OIDC configured from GitLab to AWS and an IAM role for Amazon Bedrock.
- Google Cloud's Agent Platform: Workload Identity Federation for GitLab to GCP.

Since the team already works in Google Cloud, it configures Workload Identity Federation.